Stopping the study intervention (the drug, biologic or device), a participant discontinuing or withdrawing from the study, and a participant being lost to follow-up each get their own heading in a clinical trial protocol built on the template in Anthropic's anthropics/healthcare repository. The headings are numbered 7.1, 7.2 and 7.3 in that order. Together they make up Section 7 of `FDA-Clinical-Protocol-Template.md`, an asset of the clinical-trial-protocol skill.